**It's my own tool, so I can trust whatever my background job returns, right?**

*I'm feeding test logs back to Claude, and next I want to add a deploy tool to the same loop.*

Owning the tool doesn't mean you control all the text it returns. Real output from an async tool, meaning a slow tool that runs in the background and reports later through the Claude Messages API, can carry text from outside your control. A test log is one example. Treat that output as untrusted. The stand-in `run_tests` in Anthropic's async tool loop tutorial returns only a fixed summary, so this concern arrives when you connect real work.

Your deploy tool raises a second point. A tool that takes a risky step, such as a deploy or a payment, calls for following Anthropic's guidance on handling async tool output safely.